When leadership reviews marketing each quarter, the report starts with how the quarter performed against goals and the year-to-date trajectory. It then covers ROI by channel, a summary of campaign performance, and observations on competitors and the market. Strategic recommendations for the next quarter and a budget request with an allocation plan come next, and key experiments and learnings close it. This eight-part structure is the Quarterly Business Review, or QBR, template in the `/performance-report` skill of Anthropic's marketing plugin.